**Our batch job swaps in its own key by header. Does that survive the upgrade?**

*In Go and Python we set `X-Api-Key` on individual Claude calls so they run under a different key.*

It stops working as an override. In the Python, TypeScript, Go, and PHP SDKs for Claude API version `2026-10-21`, the client's key goes out in `Authorization`, so setting `X-Api-Key` on a request adds a second key and both are sent.

In Go, use the dedicated option:

```go
client.Messages.New(ctx, params, option.WithAPIKey(otherKey))
```

In Python, override the header that now holds the key by passing this with the request:

```python
extra_headers={"Authorization": f"Bearer {other_key}"}
```

Replace any remaining `option.WithHeader("X-Api-Key", otherKey)` or `extra_headers={"X-Api-Key": other_key}`.